**`cache_creation` breakdown and server-tool writes**

`usage.cache_creation` divides `cache_creation_input_tokens`, the tokens a Claude API request wrote to the prompt cache, by TTL: `ephemeral_5m_input_tokens` and `ephemeral_1h_input_tokens`. It is the place to start when writes look unexplained. One common explanation is benign. When a request already uses caching, server tools such as web search automatically add a 5-minute write after their results, at a position you did not mark. That write is expected and is not an invalidator.